**We moved a service to Workload Identity Federation tokens, and now its Claude usage has no API key ID in the analytics results. How do I still track it?**

Track it by `actor`, the dimension that says who a request is attributed to. The Usage and Cost Analytics API (beta) reports `api_key_id: null` for any request made without an API key. That covers requests authenticated with a Workload Identity Federation token as well as requests made from the Claude Console.

For a Workload Identity Federation token, the `actor` is the service account the token acts as. Send `group_by[]=actor` and look for that service account, since a breakdown by `api_key_id` alone shows only `null` for this traffic.